The 1M token context window was extended in beta to Claude Opus 4.6 on February 5, 2026, joining Claude Sonnet 4.5 and Claude Sonnet 4, which already had it. Under the terms announced that day, long context pricing applied to requests exceeding 200k input tokens. The status changed on March 13, 2026, when the 1M window left beta for Claude Opus 4.6 at standard pricing while staying in beta for Claude Sonnet 4.5 and Claude Sonnet 4.